**Claude Fable 5.1: history must match when thinking is replayed**

Starting September 1, 2026, the API checked on Claude Fable 5.1 that everything preceding a replayed thinking block was unchanged. The check covers `system`, `tools`, and earlier messages. A change to any of them makes the replay return a 400 error for accounts that are new on or after August 31, 2026. How "new" is determined depends on the platform: on Amazon Bedrock and on Claude Models on Google Cloud (Google managed), it goes by the account's first use of any Claude model there.